**Q: Claude Desktop won't start a session on one of our Ubuntu machines. We installed the offline package and have `disableAutoUpdates` set to `true`. How can I tell what broke?**

Read the wording of the error, because it identifies the damaged component. The offline `.deb` carries two built-in components: the VM workspace bundle and the Claude CLI binary. With `disableAutoUpdates` set to `true`, Claude Desktop on Linux shows one of two messages when a packaged file is damaged:

* **Failed to start Claude's workspace**, then a message that begins **Claude couldn't install a file from its own package**: the damaged file is part of the VM workspace bundle.
* A message that begins **Claude Code's files are missing or damaged**: the damaged file is part of the Claude CLI binary.

Either way, `dpkg --verify claude-desktop` lists the damaged files, and reinstalling the package repairs them.